A used-textbook exchange asks Claude to pull title, edition and condition from seller notes in bulk, with a schema defining the shape of each reply. The importer trusts anything marked successful, and one record out of many thousands breaks it.

The feature that supplies the schema is structured outputs. In the Message Batches API, a `succeeded` result says the request worked, but in rare cases a result that used structured outputs might not match the schema. The importer should look at the stop reason, found in the message's `stop_reason` field, before using the content. On models later than Claude 5.5, a stop reason can indicate when the mismatch happened. In the Python SDK:

```python
import anthropic

client = anthropic.Anthropic()
for result in client.messages.batches.results("msgbatch_01HkcTjaV5uDC8jWR4ZsDV8d"):
    if result.result.type == "succeeded":
        print(result.custom_id, result.result.message.stop_reason)
```